`hooks module not loaded` and `hooks module did not load` are two Claude Code plugin messages with the same implication: the plugin involved is a mod. When either one appears, treat the problem as a mod that doesn't load, and troubleshoot it on that basis rather than as a general plugin install or marketplace error.